**Network hosts for the local Microsoft 365 connector**

The local Microsoft 365 connector in Claude Desktop on 3P calls Microsoft directly from the device, so devices need outbound HTTPS access beyond Claude Desktop's base egress hosts. `login.microsoftonline.com` serves Microsoft Entra sign-in, and `graph.microsoft.com` serves the Graph data APIs. The tenant's SharePoint and OneDrive hosts serve file downloads, and `*.svc.ms` serves PDF versions of Office documents. GCC High and DoD deployments use `login.microsoftonline.us` and `graph.microsoft.us` (`dod-graph.microsoft.us` for `us-gov-dod`) in place of the first two.